**Q: Re-engagement vs. win-back benchmarks in Anthropic's Marketing plugin?**

The plugin's `email-sequence` skill lists expected ranges for both sequence types. For re-engagement it gives a 15-25% open rate, a 2-5% click-through rate, a 3-8% conversion rate and a 1-2% unsubscribe rate. For win-back it gives a 15-20% open rate, a 2-4% click-through rate, a 1-3% conversion rate and a 1-3% unsubscribe rate. Opens and clicks start from the same floor in both (15% and 2%), but conversion differs clearly, since win-back's upper figure of 3% is where re-engagement's range begins. Claude is told to adjust these benchmarks for industry and audience if the user has described them.